**The check function in MCP Events server SDKs**

The check function is the one piece of code that a server author writes for an event type under the non-normative server SDK guidance of SEP-3415, the Model Context Protocol (MCP) Events Extension created 2026-10-05. It looks for changes in the upstream system since a cursor, which is a server-defined position marker. Poll, push and webhook delivery are all backed by this same function. The SDK takes care of the delivery mechanics and picks how to deliver from what the client asked for.